**Behavior-changing fixes in a preserved-thinking migration**

Behavior-changing fixes are the minority among the changes that keep replayed Claude `thinking` blocks valid. There are three kinds, and each needs an eval: replacing a compaction scheme, choosing to drop thinking at a boundary, and changing what Claude is told or trusts, for instance moving a file out of `system` or sending fewer reminders. The remaining fixes preserve behavior by construction, altering only how history is carried. A safety fix goes ahead without waiting for the eval.